**Q: If a task prompt in the clinical-trial-forecast skill conflicts with its style guide, which one wins?**

The style guide wins. The clinical-trial-forecast skill, in Anthropic's anthropics/life-sciences GitHub repository, estimates the probability that a registered clinical trial meets its goal and writes a cited report. Its report style guide, `prompts/STYLE_GUIDE.md`, is loaded into every report-writing prompt ahead of the task instructions, and it overrides anything else in the prompt. That covers the prompts for the narrative, the appendix, the summary, condensing, copy-editing and the claim-ledger edits. The guide's opening instruction to Claude sets the voice for all of them: "Write like a careful human analyst explaining the case to a colleague, not like a machine emitting compressed facts."